**Which release script does which job**

Fetching the Claude Code CLI binary for the current platform is the job of `download_cli.py`. Producing a wheel, which involves downloading the CLI binary, building, and retagging with platform-specific tags, falls to `build_wheel.py`. Changing the CLI version in `_cli_version.py` is done by `update_cli_version.py`, and changing the SDK version in both `pyproject.toml` and `_version.py` is done by `update_version.py`. All four belong to the Claude Agent SDK for Python and sit in the `scripts/` directory of the claude-agent-sdk-python repository.